Priya maintains a Django project and wants a check, before Claude Code ends its turn, that every new view has a matching entry in the URL file. A shell script was too brittle, and asking a model one question with no file access gave guesses.

Claude Code has a hook type for this. Hooks run at fixed points in Claude Code's lifecycle, and a hook with `type: "agent"` spawns a subagent that can read files, search code and use other tools to verify a condition before it returns a decision. A prompt hook (`type: "prompt"`) differs in that it makes a single LLM call.

Priya should weigh one warning first. Agent hooks are experimental, and their behavior and configuration may change in future releases. For production workflows, command hooks, which run a shell command, are the preferred choice.